**Q: Before I sit down to connect Vercel to Claude Tag, what will the form ask for? Do I need to look up a hostname for Vercel?**

You don't need to look one up. The Vercel connect form in Claude Tag has two fields. "Claude's access token" takes the access token from Vercel, which should be created from a dedicated team member seat and scoped to the team. "Allowed websites" comes preset to `api.vercel.com`. The token is therefore the value to have on hand. You reach the form from Organization settings > Claude Tag > Claude's connectors by clicking **Add** and selecting **Vercel**, and you save it with **Connect**.